**Can I just put `https://*.claudemcpcontent.com` in `frame-ancestors` for the site my MCP App embeds? It seems simpler.**

Avoid it. A connector's MCP App views load in Claude from its own sandbox host under `claudemcpcontent.com`. A wildcard such as `https://*.claudemcpcontent.com` lets the MCP Apps of other connectors frame your site as well.

Name only your connector's exact sandbox host in the site's `Content-Security-Policy` header, alongside `https://claude.ai`:

```text
Content-Security-Policy: frame-ancestors https://c3d80a4ed901ee05b21755a88273b4a4.claudemcpcontent.com https://claude.ai
```

The sandbox host shown is an example, so substitute your own. If you wanted the wildcard because the host keeps changing between conversations, set `ui.domain` on the view's `ui://` resource instead.